**Q: I'm new to agents. My understanding is that JAKALA's Performance Agents suggest campaign changes but people still sign off. Have I got that right?**

You have. At JAKALA, a Milan-based data and AI company that builds agents on the Claude Agent SDK, each major client account runs a network of specialized Performance Agents. They cover search and shopping, programmatic, social platforms, creative-asset diagnostics, and incrementality reads. Each agent connects via MCP (Model Context Protocol) to the client's ad accounts and JAKALA's geo-intelligence engine, reasons across the combined data, flags anomalies, and proposes specific actions. Review, approval, and execution belong to a team of people, called a human pod.

In Anthropic's case study, JAKALA's Amedeo Guffanti said: "The agents do not replace planners. They turn every planner into a senior planner."